**`AnthropicException`, `APIError` and `APIException` compared**

`AnthropicException` (Java), `APIError` (Ruby) and `APIException` (PHP) are the widest error classes in their Claude API SDKs, but their reach isn't equal.

| Failure | Java | Ruby | PHP |
| --- | --- | --- | --- |
| Error response | yes | yes | yes |
| Error event in a stream | yes | yes | yes |
| Client timeout | yes | yes | yes |
| Connection failure before a response | yes | yes | yes |
| Connection dropped in mid-stream | yes | yes | no |

In PHP a dropped stream raises the HTTP client's own exception or none.